**Who draws the video in a Zoom Video SDK Windows app**

Whether the app or the SDK draws the video frames depends on the UI framework, in the comparison given by the partner-built Zoom plugin's Windows UI guide for the Zoom Video SDK. In WinForms the job falls to the application, working from the Raw Data Pipe. A WPF app carries the same job and also converts to BitmapSource, so its method is listed as "Raw Data Pipe + BitmapSource". Only in Win32 does the SDK render for the app, through the Canvas API.